**Foundation and pilot compared: the first two steps of Anthropic's enterprise AI transformation approach**

In its Enterprise AI Transformation Guide, Anthropic presents what it calls a proven three-step approach to driving enterprise AI transformation at scale. The company says it developed the approach while working alongside industry leaders, and it names Cox Automotive, Thomson Reuters and NBIM as examples. The first two steps differ in what an organization does and in what it gains.

| | Step 1 | Step 2 |
|---|---|---|
| Name | Lay the foundation | Launch a pilot |
| Place in the sequence | Where organizations begin | What enterprises do next |
| Main activity | Building a solid AI foundation | Launching carefully selected pilots |
| What Anthropic specifies | Strategy development, stakeholder alignment and governance | Demonstrating value quickly while building expertise |

The first step is defined by its contents. Strategy development, stakeholder alignment and governance are the components that Anthropic says the foundation includes. The second step is defined by selection and by results: the pilots are chosen with care, they show value in a short time, and the enterprise builds expertise as they run. A third step, "Scale impact," follows the two compared here.

Alongside the approach, the guide draws on Anthropic's internal practice. It shares how the company's own teams deploy AI across functions, from engineering and legal to marketing and HR.